**Q: Attaching a customer's bucket to their linked workspace for EFS. There seem to be two storage fields. Do I need two buckets?**

One bucket goes in both. In the Claude Admin API request that attaches a customer's bucket to a linked workspace (a workspace tied to one customer's user profile) for Enterprise Frontier Safeguards (EFS), set `transcripts_storage` to the same bucket as `safeguards_storage`.

Some SDKs spell the fields differently. Java and PHP use `transcriptsStorage` and `safeguardsStorage`. C# and Go use `TranscriptsStorage` and `SafeguardsStorage`. That same request must also turn off Anthropic Human Review.